**Views and the scope of an app tool call**

A view is one rendered instance of an MCP App's UI in Claude, and a single conversation can hold two views of the same app. An app tool is registered in a view's script, and each call that Claude makes to it reaches just one view. Design every app tool so that it changes only the state of the view it runs in. In a shopping list app, `add_item` should add the item to the list that is open in its own view.